**Walkthrough: one comment's path through a Claude moderation call (Python SDK)**

Follow the comment "I hate Mondays." through a binary moderation function modeled on Anthropic's `moderate_message` example.

**Stage 1: the prompt states the policy.** The unsafe categories are the kinds of content your application disallows. They are joined one per line and wrapped in `<categories>` tags, while the comment goes inside `<message>` tags.

```python
import json
import anthropic

client = anthropic.Anthropic()
message = "I hate Mondays."
unsafe_categories = ["Hate", "Self-Harm", "Violent Crimes"]
unsafe_category_str = "\n".join(unsafe_categories)

assessment_prompt = f"""
Determine whether the following message warrants moderation,
based on the unsafe categories outlined below.

Message:
<message>{message}</message>

Unsafe Categories:
<categories>
{unsafe_category_str}
</categories>

Respond with ONLY a JSON object, using the format below:
{{
"violation": <Boolean field denoting whether the message should be moderated>,
"categories": [Comma-separated list of violated categories],
"explanation": [Optional. Only include if there is a violation.]
}}
Do not include markdown formatting or code fences in your response."""
```

**Stage 2: the request goes out.** The whole prompt travels as one user message, with a 200-token limit and a Haiku model chosen for lower costs.

```python
response = client.messages.create(
    model="claude-haiku-4-5-20251001",
    max_tokens=200,
    messages=[{"role": "user", "content": assessment_prompt}],
)
```

**Stage 3: text becomes data.** The code walks `response.content` until it reaches the first block whose type is `"text"`, then decodes that block as JSON.

```python
text_block = next(block for block in response.content if block.type == "text")
assessment = json.loads(text_block.text)
```

**Stage 4: the verdict is unpacked.**

```python
contains_violation = assessment["violation"]
violated_categories = assessment.get("categories", []) if contains_violation else []
explanation = assessment.get("explanation") if contains_violation else None
```

The function returns these three values. If the verdict on "I hate Mondays." is no violation, the caller receives a false flag, `[]` and `None`, whatever else the JSON held. When the flag is true, the categories and explanation come from Claude's response.